A forum's moderation tool stops a bulk review job and logs the reply. The developer sees zero canceled items and no download link, and suspects that the stop command failed.

The reply is consistent with a cancellation under way. The job is a Message Batch, processed asynchronously by Claude's Message Batches API, and the example cancel response looks like this:

```json
{
  "id": "msgbatch_013Zva2CMHLNnXjNJJKqJ2EF",
  "type": "message_batch",
  "processing_status": "canceling",
  "request_counts": {
    "processing": 2,
    "succeeded": 0,
    "errored": 0,
    "canceled": 0,
    "expired": 0
  },
  "ended_at": null,
  "created_at": "2024-09-24T18:37:24.100435Z",
  "expires_at": "2024-09-25T18:37:24.100435Z",
  "cancel_initiated_at": "2024-09-24T18:39:03.114875Z",
  "results_url": null
}
```

The `canceling` status and the `cancel_initiated_at` timestamp show that cancellation has begun. Both unfinished requests still sit under `processing` in `request_counts`, while `ended_at` and `results_url` remain `null`. The tool should poll the batch until `processing_status` is `ended`.